**Q: I'm brand new to this, so forgive me if I'm oversimplifying. Is writing a good prompt mostly just adding some information before I ask my question?**

That is close to how Anthropic puts it. Its article "Best practices for prompt engineering for 2026" says that prompt engineering, at its most basic level, is just modifying the query you pass to your LLM (large language model), and that often this simply means adding information to the query before you make your actual request. The harder part is selection. According to the article, the secret to a great and effective prompt is knowing which information is the right information to share, so the skill lies in choosing what goes in front of the request.